# How to add a metric partway through an eval hill-climb

Eval hill-climbing, the workflow behind `/claude-api hillclimb`, improves a Claude-powered app against a fixed eval: run it, read the failures, change the code, run again. Each round produces a variant whose files sit in a `vN/` folder under the flow directory, `.claude/hillclimb/<flow>/`.

Sometimes a quick scratch script turns up a measurement the eval never captured, and that measurement changes which variant looks best. Hold the recommendation until the metric is part of the record.

1. Add the metric to the runner's grader, so every result row carries it.
2. Declare it in `_state.json` under `metrics`.
3. Re-grade the existing variants in place. All of them are then measured the same way, and the comparison is apples-to-apples.
4. Rebuild the HTML report and the status table.
5. Make the recommendation.

Some metrics cannot live on a row because they are computed across cases. Inter-rep consistency, meaning how much repeated runs agree with one another, is one example. For such aggregates, write a table comparing the variants into `metrics.md`. The full report viewer (built by `build-report.mjs`, as opposed to the lite builder) renders that file, so the comparison itself is preserved along with any prose about it.

These steps serve one rule: any metric that shapes the choice of variant has to appear on the rows, in the status table and in the report before the choice is made. The user should be able to check every number behind the pick with only the flow directory in hand, reading `report.html`, `narrative.md` and the `vN/` files, with no access to the chat in which the work happened.